**Q: Starting a Python MCP server. What goes at the top of the file?**

The quick reference in the Python MCP server guide of Anthropic's mcp-builder skill (in the anthropics/skills repository) lists five key import lines:

```python
from mcp.server.fastmcp import FastMCP
from pydantic import BaseModel, Field, field_validator, ConfigDict
from typing import Optional, List, Dict, Any
from enum import Enum
import httpx
```

`FastMCP` is the high-level server framework from the official MCP Python SDK. The four Pydantic names serve input validation: in the guide's examples, input models subclass `BaseModel`, parameters are declared with `Field`, custom checks use `field_validator`, and model options are set with `ConfigDict`. The list is completed by four names from `typing`, the `Enum` class and the `httpx` library.